A "can't tell" verdict marks an unresolved single change in a measured latency search on a Claude API workload. It applies in two cases: the change's quality on the eval is within the noise of the quality bar, or its seconds are within the noise. Noise here is the variation in measurement that can hide a small difference. The verdict does not end the change's chances, since it stays in play where the point estimate (the measured value itself) is favorable.